One route can receive Zoom Team Chat webhooks and pass each to the right function. Signature verification comes first, before anything in the body is used. Next the code reads `event` and `payload` from `req.body`, and a `switch` statement dispatches `endpoint.url_validation`, `bot_installed`, `bot_notification`, `interactive_message_actions` and `app_deauthorized` to separate handlers. This design is the basic handler pattern in the webhook guide of the Zoom plugin for Claude, and its route opens as follows:

```javascript
app.post('/webhook', (req, res) => {
  try {
    // Step 1: Verify signature
    verifyZoomWebhookSignature(req);
```